**Our team is arguing about this. If someone stops the investigational treatment but stays enrolled, do we still have to track safety events under the NIH/FDA template in Anthropic's healthcare repo?**

Yes. Section 7.1 of the NIH/FDA clinical trial protocol template says reasonable efforts must be made to undertake the safety follow-up procedures specified in the protocol. Their purpose is to capture adverse events (AE), serious adverse events (SAE) and unanticipated problems (UPs). The template also asks authors to describe the efforts they will make to keep following participants who discontinue the study intervention but remain in the study, especially for safety and efficacy endpoints where applicable.